A university security club finishes a study session with two findings on the whiteboard. One member coaxed Claude into a harmful answer with a cleverly worded prompt. Another thinks she found a technical flaw in one of Anthropic's systems. The club president, Owen, plans to bundle both into a single message.

They belong in different places, because Anthropic has two public reporting paths. The coaxed answer is a model safety issue, a category that includes jailbreaks, prompt injections and harmful outputs. It goes to the Model Safety Disclosure Program on HackerOne, after a read of the program policy; that program is not a bug bounty and pays no monetary rewards. The technical flaw is a potential security vulnerability, which is reported by reviewing Anthropic's Responsible Disclosure Policy and its section "How to Submit a Report." Owen should split the findings accordingly.